**Reading part of a long PDF and capturing diagnostics**

Elliot's agent answers questions about equipment manuals that run to hundreds of pages, though the answer usually sits in one chapter. He splits the PDFs by hand beforehand. When something misbehaves, he also wants to switch on detailed logs from his own code. He works with the Claude Agent SDK for TypeScript.

Version 0.2.30 added features for both. `FileReadToolInput` gained an optional `pages` field for reading specific PDF page ranges, and `FileReadToolOutput` gained a `parts` output type for page-extracted PDF results. Code that inspects file-read results should handle `parts`. Since `pages` is optional, reads can also leave it out.

For diagnostics, the release added the `debug` and `debugFile` options, which give programmatic control of debug logging. Elliot can set them from his app when he investigates a problem.